The Dremio Cloud listing in the Claude marketplace compares what AI agents get from Dremio with what human teams already use. It says that agents working through Dremio's Model Context Protocol (MCP) server benefit from "the same semantic consistency and performance that teams rely on for analytics and BI." The listing pairs this with its claim that agents see only the data they are authorized to see.